**What happens to Cowork tasks when an admin switches a mode off**

Outside third-party deployments, a Cowork task in a mode that an administrator has just disabled moves down to a lower mode the next time it starts or gets a message. Claude Desktop v4.29.0, dated 2026-10-27, described this for two modes, Auto and Skip all approvals. That release also moved organization-level control of Skip all approvals from the Claude Code settings to the Cowork setting, leaving any Claude Code managed settings on the device itself in force.